Disabling dynamic workflows in Claude Code removes several things at once. The `/workflows` progress view, the workflow commands, and the `/workflow-authoring` skill all become unavailable. The `ultracode` keyword stops triggering a run, and the Ultracode toggle disappears from `/effort`. Disabling does not interrupt work underway: a run that had already started keeps going.